**Q: Is auth mandatory for every MCP server?**

No. In the Model Context Protocol (MCP) specification, version 2026-07-28, authorization is marked OPTIONAL for implementations, so an MCP server or client can leave it out. The rules come into play once you decide to support it. At that point, an implementation that uses an HTTP-based transport SHOULD conform to the MCP authorization specification, which is built on OAuth 2.1 and related standards. That requirement level is SHOULD rather than MUST, and it covers HTTP-based transports only. STDIO implementations and those on other transports follow separate guidance.